Two variables change when a person signs in to manage a Claude Console organization with the `ant` CLI and the `org:admin` scope: the API key variable is cleared with `unset`, and the token variable is filled with `export`. Neither change reaches other shells. There are two ways to undo them. You can close the terminal session, or stay in it, remove `ANTHROPIC_AUTH_TOKEN` and restore `ANTHROPIC_API_KEY` if you rely on it. These changes are why the commands belong in a shell kept for administration.